**The Pigment connector for Claude**

Pigment appears in the Claude marketplace as a connector, an integration that lets Claude work with data held in another product. Its listing carries the tagline "Analyze business data" and opens with the connector's purpose: "Analyze data from your Pigment workspace without leaving Claude." The data comes from the user's Pigment workspace, and the analysis takes place in Claude.

Four activities are named in the listing. Users can query metrics, surface insights, generate forecasts and create reports, in each case drawing on their Pigment data. One condition applies to all four. In the listing's words, "All requests respect your existing permissions and access controls." The statement covers every request, so a forecast or a report is subject to the same permissions as a query about a single metric.

The listing also says whom the connector is meant for. It calls Pigment ideal for three groups, namely finance teams, analysts and planners, and it qualifies that description by need: these are people who want quick insights from their planning data so that they can make informed decisions. That description of fit is the listing's own claim about the connector. The marketplace page offers an "Add to Claude" link for those who want to use it.